A team is moving its code-migration tool to Claude Managed Agents. Migrations run long, with many file reads and command outputs, and the old version had a home-made routine that summarized early history before the conversation grew too large for the model. The team wonders whether to port that routine.

Managed Agents sessions include context compaction as a built-in feature. A session is a stateful interaction with an agent, and its history grows as work proceeds. When a session approaches the maximum context, the API automatically condenses the session history so that the interaction can keep going.

The team can therefore leave its summarizer behind. It creates the session and sends `user.message` events as usual, and the condensing happens on the API side when the history nears the limit.